While writing a test plan for a remote support app, a QA tester reaches the button that lets a participant share content in a call. He needs to know whether he can assume that it works in every case, and what users should see when it doesn't.

He can't assume it. The partner-built Zoom plugin (anthropics/knowledge-work-plugins repository) says in its React Native Video SDK troubleshooting notes that the crawled React Native share docs include explicit "not supported" caveats for some share paths and features. The recommended action is to gate share features by runtime capability checks and to provide a fallback UI. In practice, the app checks while running whether a share feature is available before offering it, and shows an alternative interface otherwise. His plan should therefore test both the supported path and the fallback.